Mei leads a small engineering team that is comfortable letting Claude Code run shell commands in isolation. A colleague proposes letting Claude click through desktop apps as well, and Mei assumes the same isolation will apply.

It won't. The sandboxed Bash tool isolates filesystem and network access. Computer use, the Claude Code CLI feature that lets Claude see the screen and operate macOS apps, runs on the actual desktop with access to whichever apps the user approves. Claude checks each action and flags potential prompt injection from on-screen content, but the trust boundary differs from the sandbox's.

Computer use is available on Pro, Max and Ultra plans. On Team and Enterprise it is in public beta, needs Claude Code v2.1.336 or later, and must be turned on by an Owner. Best practices are in the computer use safety guide at https://support.claude.com/en/articles/14128542.